# Code review: a "rewind with a new prompt" feature in Python

The application uses the Python SDK helper for message threads, the Claude Messages API beta (header `message-threads-2026-08-12`) that keeps a conversation server-side between turns. The feature should discard the last few turns and retry under a different system prompt. The configured model has preserved thinking. The submitted change reads:

```python
retry = thread.fork()
retry.update(...)  # sets the new system prompt
```

**Comment 1: this doesn't rewind.** `fork()` always takes the entire conversation. It has no way to begin at an earlier response, so the unwanted turns come along. Take `thread.params`, cut `messages` back to the point you want, and start a new thread from that.

**Comment 2: thinking blocks survive the fork.** Updating a fork before its first turn is normally a valid way to change `system` or `tools`. On a model with preserved thinking, use the params and leave the thinking blocks out, because a fork carries them over.

**Comment 3: pass the request options again.** `thread.params` holds the helper's fields and the complete conversation, and passing it to the method that creates a helper yields a new thread, here with a different `system`. It does not include request options in Python. Ruby is the only SDK whose params keep them. For teammates porting this, the accessor is `thread.Params` in C# and Go, `thread.params()` in Java and `$thread->params()` in PHP.

**Comment 4: count the cache breakpoints.** The first turn of a fork drops the `cache_control` breakpoints of earlier turns. A thread built from the params does not: each message goes out as it was given, breakpoints and all. If this app marked many turns for caching, trim the marks so the request stays within the limit of 4.

Requested change: replace the fork with a new thread created from edited params.